Download entries in a `browser_state` block's `state_changes` are rendered by the Claude API as one text line each, in entry order, for the browser use tool (`browser_toolset_20260801`). The lines follow the result's text after a blank line and precede any Tab Context footer (the API's tab summary). All member results carry them, `zoom` and tab-management results included. A result lacking a `text` block gets them as their own text block. Describing the download yourself is unnecessary.

```text
Download completed with download_id: dl-1, URL: "https://example.com/pricing/price-list.csv". Saved to "/home/user/downloads/price-list.csv". Size: 48213 bytes.
```